**Q: Could someone show actual commands? On our Claude apps gateway I want every developer at $500 a month, and each contractor held to $100 a day as well.**

With the `admin:` block enabled in `gateway.yaml`, send two `POST` requests. Amounts are strings of USD cents. The first sets the org-wide default for every developer:

```bash
curl -sS https://claude-gateway.internal.example.com/v1/organizations/spend_limits \
  -H "x-api-key: $GATEWAY_ADMIN_WRITE_KEY" \
  -H "Content-Type: application/json" \
  -d '{"scope": {"type": "organization"}, "amount": "50000", "period": "monthly"}'
```

The second layers a tighter daily cap on each member of the `contractors` group from your identity provider:

```bash
curl -sS https://claude-gateway.internal.example.com/v1/organizations/spend_limits \
  -H "x-api-key: $GATEWAY_ADMIN_WRITE_KEY" \
  -H "Content-Type: application/json" \
  -d '{"scope": {"type": "rbac_group", "rbac_group_id": "contractors"}, "amount": "10000", "period": "daily"}'
```

Swap in your own gateway's hostname for the example one.